**A PDF server that needs no API keys**

Users of Anthropic's PDF Viewer plugin (anthropics/knowledge-work-plugins on GitHub) supply no API keys, connect to no remote service for the PDF server and do not start that server by hand. The work is handled on their own machine by a local MCP server that runs via `npx` and comes up automatically as the plugin loads. That server is named `@modelcontextprotocol/server-pdf`.